# Lab: find three mismatches in one assertion

This lab uses Workload Identity Federation on Claude Platform. A workload sends a JWT (the assertion) to `POST /v1/oauth/token`, and Anthropic compares its claims with a registered issuer and a federation rule. All values are invented for practice.

Decode the payload of the token held in `$JWT`:

```bash
jq -rR 'split(".")[1] | gsub("-";"+") | gsub("_";"/") | @base64d | fromjson' <<< "$JWT"
```

Assume the relevant claims are:

```json
{
  "iss": "https://auth.example.net:8443",
  "aud": ["reports", "claude-access"],
  "sub": "jobs:nightly-export",
  "environment": "staging"
}
```

The configuration is:

| Setting | Value |
| --- | --- |
| `issuer_url` | `https://auth.example.net` |
| `audience` | `claude-access` |
| `subject_prefix` | `jobs:nightly` |
| `claims` key `environment` | `production` |

**`iss` fails.** The claim has to equal `issuer_url` byte for byte, and the token includes a port that the registration lacks. A different scheme or an extra trailing slash would fail in the same way.

**`aud` passes.** With an array, one element must equal the rule's `audience` exactly, and `claude-access` does. A near match such as `claude-access-v2` would not.

**`sub` fails.** The configured value has no trailing `*`, so it is an exact comparison, and `jobs:nightly` is not `jobs:nightly-export`. Changing the rule to `jobs:nightly*` makes it a prefix match that this subject satisfies. `Jobs:nightly*` would still fail, because the comparison is case-sensitive.

**`environment` fails.** Each key in the rule's `claims` map is compared with the top-level claim of the same name, and the token says `staging` where the rule expects `production`. Here the rule may well be doing its job, so decide whether the workload or the rule is wrong before editing either one.